**To connect my Claude Tag bundle to a channel, I pass Slack's channel ID, like `C05HJKL6MNP`, correct?**

No, the attach request takes the channel's Claude Tag `id`, such as `slch_011CZkZmRt4vNq8sHbYw2KdX`. Get it from `data` in the response of `GET /v1/organizations/claude_tag/slack_channels`, which you query with Slack's workspace and channel IDs. Then post it to the bundle's `targets` path:

```bash
curl -X POST \
  "https://api.anthropic.com/v1/organizations/claude_tag/bundles/$BUNDLE_ID/targets" \
  -H "content-type: application/json" \
  -H "x-api-key: $ANTHROPIC_API_KEY" \
  -H "anthropic-version: 2026-10-21" \
  -H "anthropic-beta: experimental-claude-tag-2026-10-21" \
  -d '{
    "type": "slack_channel",
    "slack_channel_id": "slch_011CZkZmRt4vNq8sHbYw2KdX"
  }'
```

The Claude Tag API is in beta and available on a Claude Enterprise plan. Anyone who can work with Claude where the bundle applies can have Claude use its credentials.